**Q: For OpenShell ceilings in the openshell-policy quickstart, I generate the signing key on the box that runs the sandboxes, since that's where it gets checked. Yes?**

No. In the openshell-policy quickstart of anthropics/claude-quickstarts, the signing key is made on the policy owner's machine and not on the sandbox host. A ceiling is the file that states the most network access one kind of agent may ever hold. A person writes and signs it, and nothing in the quickstart accepts one that is unsigned or changed since. The policy owner creates the key with:

```sh
agentpolicy ceiling keygen --key <file> --identity <you@corp>
```

The command prints the entry to add to `policy/signers.yaml`.